An administrator of self-hosted Claude Managed Agents who wants alerts to arrive in an inbox has to set up email on the server as the first step. That setup is the condition for getting email alerts from risk detection, the feature that is turned on in the server's console and checks chosen agents' sessions for risks.